Leftover TODOs, placeholder text and empty sections are things you can rule out in writing when a Claude Managed Agents session produces a competitor-pricing report. You can likewise demand a single `report.md` in /mnt/session/outputs/, a source URL behind every claim, a summary table giving each competitor one row, and prices current as of the run date with each row saying where it was read from. Put these lines in a plain string, treat them as a starting point to tune, and supply that string as the `content` of the text rubric on `user.define_outcome`.